**Adding a tool right after a conversation is compacted**

Adding a tool to `tools` or rewording the system prompt just after compaction can still fail on the Claude Messages API. On November 9, 2026, Anthropic triggered compaction with a request of about 55,700 tokens against a trigger of 50,000, on Claude Fable 5.2 and Claude Opus 5.5. Returning the reply (a compaction block, then a thinking block) worked when unchanged, while either edit produced a 400 error. The requests set `prefix_mismatch_behavior` to `"error"`, and the rejections came from thinking-block prefix checks.